The `verify` tags used by the legal-clinic memo skill in Anthropic's claude-for-legal repository are `[web search — verify]` and `[model knowledge — verify]`, for citations found by web search or recalled from training data. According to the skill, citations carrying them have a higher fabrication risk than citations retrieved through a research tool and should be checked first. The skill also says never to strip or collapse the origin tags on citations, calling them the supervisor's fastest signal about which citations to verify.